A `tool_result` block reports a tool's output to the Claude API and names the call it answers through `tool_use_id`. In the Anthropic Python SDK with thinking on, build one per `tool_use` block, then repeat the request with identical `model`, `max_tokens`, `thinking` and `tools`. Here `response` is the first reply, `weather_tool` is the tool definition sent earlier, and `response.content` returns unchanged so any `thinking` blocks survive.

```python
tool_results = [
    {
        "type": "tool_result",
        "tool_use_id": block.id,
        "content": "Current temperature: 72°F",
    }
    for block in response.content
    if block.type == "tool_use"
]

continuation = client.messages.create(
    model="claude-opus-5-6",
    max_tokens=16000,
    thinking={"type": "adaptive", "display": "summarized"},
    tools=[weather_tool],
    messages=[
        {"role": "user", "content": "What's the weather in Paris?"},
        {"role": "assistant", "content": response.content},
        {"role": "user", "content": tool_results},
    ],
)
```